**Got an access token from Workload Identity Federation. Does it go in `apiKey()`? Java.**

No, it goes in `authToken()`. The Anthropic Java SDK has a separate builder method for each kind of credential you can pass yourself. `authToken()` takes an access token, such as one that Workload Identity Federation issues, and `apiKey()` takes a Developer API key.

```java
import com.anthropic.client.AnthropicClient;
import com.anthropic.client.okhttp.AnthropicOkHttpClient;

AnthropicClient client = AnthropicOkHttpClient.builder()
    .authToken("my-access-token")
    .build();
```

With a Developer API key, that line becomes `.apiKey("my-anthropic-api-key")`. Passing the token by hand is optional for federation, since `fromEnv()` can find a credential from Workload Identity Federation without your setting either option.